Sunita keeps a log of every time her session's model changes. She sees entries when she resumes a session or enters plan mode, yet none for a turn that a backup model answered, and she wonders if her logger missed it.

Her logger is a `PostModelSwitch` hook in Claude Code (v2.1.251 or later), which fires after the session's model changes. Claude Code runs it after four kinds of change:

- a switch that she or a client requested
- an automatic model fallback, which changes the session's model
- a setting such as `opusplan` entering or leaving plan mode
- the model being restored when she resumes a session

The missing entry is expected. When a model from a fallback model chain serves a turn, Claude Code does not run `PostModelSwitch` hooks, because the substitution lasts a single turn and the session's model stays the same.